**Total thread effort or time spent busy: picking the right field**

An engineer asking how much thread time a Claude Managed Agents session accumulated wants every thread's time added together, concurrent stretches included. That per-thread sum is in `stats.active_seconds`, part of the session's timing statistics. Someone asking how long the session was busy at all wants time with one or more threads running, without counting overlap twice. That figure lives in the cumulative usage object as `usage.active_seconds`.